**Slight panic here. The Claude cost report says `"amount": "123.45"` for a day when I barely ran anything. Did I really spend $123?**

You spent about $1.23. In results from the Claude API's legacy `GET /v1/organizations/cost_report` endpoint, `amount` is expressed in the lowest currency units, such as cents. A value of `"123.45"` with currency `"USD"` represents $1.23, so reading it as dollars overstates the cost a hundredfold.

Two details matter when you process the field. First, `amount` is a decimal string and not a JSON number, so parse it before doing arithmetic. Second, the accompanying `currency` field gives the currency code for the amount, and it is currently always `"USD"`.